**Why is there a silent wait before the thinking summary on Claude Opus 5.6?**

*I stream with `"display": "summarized"` on `claude-opus-5-6` and assumed the summary would track the reasoning in real time. Users stare at an empty panel instead. What can I show them?*

On Claude Opus 5.6, and on Claude Sonnet 5.6 as well, the thinking summary (the condensed account of Claude's reasoning) is delivered after the reasoning finishes. A streaming loop on the Claude API that prints `thinking_delta` events therefore has no summary to print at first, and outputs it following a pause. That timing is how these two models behave. To fill the gap, use thinking titles, which let your app show status while the user waits for the summary.